Root-cause fixes are preferred to line rewording in eval hill-climbing, where a Claude-powered app is edited and rescored on a fixed eval round after round. Typical forms are rewriting the part of the prompt that produces the failure and adding a rule or capability that was missing. Such a fix is judged by its effect, and the size of the diff is irrelevant. It can be very small: one missing fact, a new tool or a different `effort` setting may be the entire change.